**I added a deny rule of `Write(/config/**)` to my Claude Agent SDK app and Claude still writes files there. Why?**

A path rule written as `Write(path)` matches no call at all, so your rule does nothing. The same is true of `NotebookEdit(path)`. In the Claude Agent SDK, the scoped rules that accept a path pattern are `Read` and `Edit`, and an `Edit(path)` rule covers every built-in tool that writes files, `Write` and `NotebookEdit` among them. Change the tool name in your rule and keep the pattern. In Python:

```python
from claude_agent_sdk import ClaudeAgentOptions

options = ClaudeAgentOptions(
    disallowed_tools=["Edit(/config/**)"],
)
```

That one entry applies whether Claude reaches for `Edit`, `Write`, or `NotebookEdit`. The TypeScript option is named `disallowedTools`.